Tidying up after a launch, an engineer on an event-ticketing chatbot sees statements in Anthropic's role policies that seem unused, along with lifecycle rules for folders she has never opened. She drafts a change to trim both.

The Amazon S3 storage stack for Enterprise Frontier Safeguards (EFS) on Claude Platform is meant to remain as the CloudFormation template deployed it. The bucket configuration, the bucket policy, the KMS key's policy, the IAM roles and the roles' policies must not be edited afterwards. The single exception is setting `ReviewExpiryDays`, the number of days after which review files expire.

Lifecycle rules are checked. A bucket that is missing one of the required rules, or that has an added expiry rule, fails **Test setup** in the Claude Console or a later check. Some policy statements were unused by Anthropic when the template was written; they are there so that a later use needs no update.